Claude Desktop on 3P is the name Anthropic's docs use for Claude Desktop on a third-party provider. It is the alternative to Claude Enterprise, where Anthropic hosts the models and stores the organization's conversation history. In the 3P setup, the desktop app routes all model inference through a provider that the organization configures, so prompts and responses travel through that provider. Four kinds of provider are possible: Amazon Bedrock, Google Cloud's Agent Platform (formerly Vertex AI), Microsoft Foundry, or the organization's own LLM gateway.